**Decision guide: can the official etoro connector handle this request in Claude?**

Once an etoro account is connected to Claude through etoro's official connector, a request can be sorted by asking whether it reads information or acts on the account.

*Is it a question about your own account?* Ask Claude. Your etoro portfolio, your open positions and your balances are all within the connector's scope.

*Is it a question about a price?* Claude can take this too. The connector covers live prices and historical prices for stocks, ETFs, crypto and commodities.

*Do you want to know how Popular Investors are positioned?* That is also something the connector lets you ask about. Seeing their positioning is different from copying, however, and copying is one of the actions that the connector cannot perform.

*Do you want to place, close, copy or transfer?* The connector does none of these, because it is read-only. For a trade, Claude will direct you to etoro's app or to etoro on the web, where you review the trade and confirm it yourself.

The connector supplies Claude with three tools, and this is the complete list on its marketplace page:

- `execute-read`
- `get-all-routes`
- `get-route-spec`

The word "execute" in the first name should not be taken as a sign that trades can be executed from Claude, since the read-only limit is stated for the connector as a whole.